An operations engineer at a university lab wants to give researchers a set of MCP servers in Claude Desktop, switch off a few more built-in tools, and give the app its own list of reachable hosts. The lab's Claude apps gateway hasn't been upgraded in a while.

All three belong in the `desktop` block of a gateway policy: Claude Desktop's own `managedMcpServers`, `disabledBuiltinTools`, and `coworkEgressAllowedHosts`. Each requires Claude Code v2.1.232 or later on the gateway server. Before that version, the gateway accepted a fixed list of 11 feature-gate keys and rejected every other key at boot, so the upgrade comes first.

The shape of the MCP setting deserves attention. Claude Desktop's `managedMcpServers` takes an array value rather than an object. It is a separate setting from the `managedMcpServers` in the `cli` block, which provides servers to Claude Code clients.